# Incident review: the day a Console setup became a Python script

**Background.** A team using the Claude Managed Agents beta had always made its cloud environments (the sandbox configurations that sessions run in) through the Claude Console. That form opens with **Limited** selected and nothing further allowed. An engineer then scripted the step with the Python SDK.

**First fault.** The script sent `config={"type": "cloud"}` and no `networking` field, on the assumption that the API matched the Console. It does not. An API create request lacking `networking` receives `unrestricted` mode: full outbound access apart from a general safety blocklist.

**Second fault.** The quick fix added `"networking": {"type": "limited"}`. Another environment in the script also declared `packages`, and the API rejected it with a 400 error. Combining `packages` with `limited` networking requires `allow_package_managers` to be `true` inside `networking`.

**Resolution.** The agent needed one API host, its MCP servers and the package managers, so the team wrote that down exactly:

```python
environment = client.beta.environments.create(
    name="api-access",
    config={
        "type": "cloud",
        "networking": {
            "type": "limited",
            "allowed_hosts": ["api.example.com"],
            "allow_mcp_servers": True,
            "allow_package_managers": True,
        },
    },
)
```

The two booleans grant access on top of what `allowed_hosts` lists.

**Actions agreed.**

1. Every create request states `networking` explicitly.
2. `limited` is the standard mode. `unrestricted` is reserved for an agent that must visit sites nobody can list beforehand, and only after its risks are reviewed.
3. Each `allowed_hosts` list holds the minimum the agent requires and is audited regularly.